**Sessions that work in parallel: messaging, goals and retries in Claude Code**

Claude Code, Anthropic's agentic coding tool, lets one session communicate with another through two tools. `SendMessage` delivers a message to a peer session, and `ListAgents` shows which peers exist. Version 2.1.239 brought this cross-session messaging to Windows, so sessions across a user's machines can message and find each other there as on macOS and Linux. That release also made `ListAgents` report a session's own name, which is the name peers use to message it. Both `ListAgents` and the `/list-agents` command began listing live teammates; previously only subagents and other sessions appeared.

Delivery failures had become visible one release earlier. In 2.1.238, a message sent to a session on the same machine that refuses inbound messages, for example one set to `crossSessionInbound: "refuse"`, began coming back to the sender as "refused" instead of a silent success. A session whose inbox drops messages because of a rate limit or a full queue now tells the sending session as well.

Unattended work got two adjustments in 2.1.239. The first concerns `/goal`: repeat check-ins on long-running background work back off to 30 minutes, then 1 hour, then every 2 hours, where they used to recur every 30 minutes. Choosing a session from the `claude --resume` picker also restores its active goal. The second concerns persistent retry mode, controlled by `CLAUDE_CODE_RETRY_WATCHDOG`. When it meets an organization spend-limit error or an out-of-credits error, it fails immediately rather than waiting indefinitely for a reset.